The Google Slides plugin for Claude operates on presentations that the user links to. Looking up a presentation by its name or creating a brand-new one takes a second connection: the user connects Google Drive as well. With only Google Slides connected, the user points Claude at a deck by supplying its link.